Import rather than recreate: that is the approach for Workload Identity Federation resources that already exist before automation takes over a Claude Platform organization. The automation first calls the Admin API list endpoints for service accounts, federation issuers and federation rules, authenticating with an OAuth token that has the `org:admin` scope. It then brings what they return into its infrastructure-as-code state. This applies to issuers, service accounts and rules that someone set up earlier by hand in the Claude Console with the **Connect workload** wizard.